**I've run stateful services for years without drama. What was the root objection to state in MCP?**

SEP-2575, "Make MCP Stateless", created on 2025-06-18, traced the trouble to one dependency. A stateful Model Context Protocol (MCP) server has to keep session state from previous requests in order to understand the ones that follow. The authors argued that this runs directly against the design of modern, cloud-native systems, which favor stateless services because they are resilient and scale well. The proposal then listed three resulting problems: difficult load balancing, poor fault tolerance when a server instance fails, and extra implementation work for both server and client developers.